Available economic releases and indicator history can be turned into a macro brief with sources by the FXMacroData plugin for Claude. The word "available" is part of the plugin's description, so the releases behind the brief are those that are available. Of the six slash commands in FXMacroData, the one that builds this sourced brief is `/macro-brief`.